**We're cleaning up and want to archive an old service account in our Claude organization. Will its API keys survive that?**

They will not. A service account key is a type of Developer API key that acts as the service account, and it stops working when that service account is archived. Find out which workloads still send the key before you archive the account.

Check more than one workspace while you look. A service account key works either in a single workspace or in the workspaces where the service account's role allows API use, so the same key may be in use across several of them.